**Setting up a scheduled job for `axt-verify`. Which flag takes the key, and how often should it fire?**

No flag takes the key. `axt-verify`, the verifier for the Access Transparency transparency log (beta), reads your Compliance Access Key only from the `ANTHROPIC_COMPLIANCE_ACCESS_KEY` environment variable. It does not accept the key from a file either. Schedule the `run` command, passing your organization UUID with `--org` and a state file path with `--state`:

```bash
export ANTHROPIC_COMPLIANCE_ACCESS_KEY="<your Compliance Access Key>"
axt-verify --org 25f6429a-3293-49bf-afed-cb312911554b \
  --state /var/lib/axt-verify/25f6429a-3293-49bf-afed-cb312911554b.state \
  run
```

Replace the example UUID with your own. The state file is where each run saves what the next one starts from. Daily is the minimum frequency, and hourly is reasonable.